# Code review: a script that re-enables a Claude API key

**Change under review:** a shell step that calls Enable API Key, a beta organization endpoint of the Claude API that turns a disabled key back on. The author's notes say that the step logs the HTTP status on failure and logs `principal.id` on success.

```bash
curl https://api.anthropic.com/v1/organizations/api_keys/$API_KEY_ID/enable \
    -X POST \
    -H 'Content-Length: 0' \
    -H 'anthropic-version: 2026-10-21' \
    -H "Authorization: Bearer $ANTHROPIC_API_KEY"
```

**The request is approved as written.** It is a POST without a body, the key's ID sits in the path, and the credential travels as a bearer token.

**Failure logging needs more than the status.** This endpoint puts its specific codes in the response body at `error.details.error_code`. Status 400 can come with `org_api_key_limit_exceeded` or with `workspace_api_key_limit_exceeded`. Status 403 can come with `api_key_requester_unconfirmed` or with `sandbox_egress_restricted`. Logging the status alone collapses four outcomes into two, so please log the code as well.

**Add a fallback branch.** The general Claude API HTTP errors are possible here too. The handler should cope with a failure that matches none of those four codes.

**The success log reads the wrong field.** In the example 200 response, `principal` is `{"type": "user_actor", "user_id": "user_01WxYzAbCdEfGhJkMnPqRsTu"}`, so the ID is at `principal.user_id`. The object that uses `id` is `created_by`, shaped as `{"id": "user_01WxYzAbCdEfGhJkMnPqRsTu", "type": "user"}`. If the log should also show the workspace, the same response gives `scope` as `{"type": "workspace", "workspace_id": "wrkspc_01AbCdEfGhJkLmNpQrStUvWx"}`, next to a `key_type` of `"user"`.